**What a window full of processed files does to an agent**

Hundreds of thousands of tokens of file content, mostly material the agent had already worked through and noted, accumulated in the context of the Claude Cookbook's baseline agent run (March 20, 2026), where nothing managed context. That single condition shows up differently depending on window size. With the 200K tokens of earlier Claude models, the API refuses the next request, which is a hard stop. With 1M tokens the agent carries on while its recall of early documents weakens, which is known as context rot.